The campaign drafts are finished, and Leila needs opinions from a designer, her director and an outside partner. Claude built her an interactive artifact on Claude.ai, a single view that shows the carousel, thread and emails together, but two of the three reviewers have never signed up for Claude. Her fallback is to take screenshots of every tab and email them around.

Publishing the artifact replaces the screenshots. After an artifact has been created, it can be published, which creates a shareable URL that she can send to others. Recipients don't need Claude accounts to view published artifacts, so all three reviewers can open the link. Leila publishes the artifact, copies the URL and sends it out with her questions. This suits brainstorming and sharing ideas with teammates and other stakeholders.